The ARAG Spain Insurance Products connector for Claude, which helps users explore ARAG insurance in Spain, provides four tools. Its Claude marketplace listing names them as follows:

```
calculate_rental_price
get_arag_contact_details
get_rental_product_information
record_ui_action
```

At launch the connector supports ARAG Home Rental, an insurance product designed for landlords of residential properties in Spain.